A chat message from a colleague reads "use anthropic-ai/sdk," and a developer at a wedding-planning site cannot tell whether it refers to the Deno service or the older PHP booking pages. Both are about to call Claude.

The confusion is understandable, since two Anthropic SDKs have nearly identical names and the same latest version:

| Language | Package | Registry | Latest |
| --- | --- | --- | --- |
| TypeScript | `@anthropic-ai/sdk` | npm | `1.25.0` |
| PHP | `anthropic-ai/sdk` | Packagist | `1.25.0` |

The name with the leading `@` is the TypeScript SDK. It supports Node.js, Deno, Bun, and the browser, so the Deno service is covered. The name without the `@` is the PHP SDK, which is designed around value objects and the builder pattern. Read literally, the colleague's message names the PHP package, the one that belongs in the booking pages.